**Self-check: true or false about effort on Claude Opus 5.5**

Effort is the Claude API setting for how many tokens Claude spends on a response. The statements below refer to Anthropic's example sweep, in which one prompt (a recommendation in under 200 words) ran three times at each level on Claude Opus 5.5. Counts for other prompts and models will differ.

**1. "Every step up in effort produced more output tokens than the step below."**
False. Output was 468–495 tokens at `low`, 540–569 at `medium` and 450–578 at `high`. The bottom of the `high` range is lower than anything seen at `low` or `medium`.

**2. "The two highest levels were close in cost."**
False. `xhigh` produced 655–722 output tokens and `max` produced 3,352–6,835, which is about 5–10 times as many. Reserve `max` for cases where testing shows a measured gain.

**3. "Higher effort made the text that the user saw much longer."**
False. The reply remained around 400–480 tokens at all levels, since the prompt had set the length. Thinking tokens made up the difference between levels.

**4. "A run at `high` can think less than a run at `medium`."**
True. One `high` run on Claude Opus 5.5 used fewer thinking tokens than any of the `medium` runs. Because runs vary, levels are compared across many prompts using averages.

**5. "All supported Claude models accept `low`, `medium`, `high`, `xhigh` and `max`."**
False. Those are the five levels in rising order, but `xhigh` and `max` are not available on every model. A sweep must drop whichever levels its model lacks.